A product manager asks the company's privacy counsel whether a new recommendation feature needs a formal privacy write-up before work continues. Counsel wants a quick sort first, and a document in the company's usual layout if one is called for.

The `privacy-legal` plugin in Anthropic's Claude for Legal splits this into two agents. Privacy Triager decides among three outcomes for a processing activity: it needs a PIA (Privacy Impact Assessment), it needs a mandatory GDPR DPIA (data protection impact assessment), or it can proceed.

```
/privacy-legal:use-case-triage
```

PIA Generator then covers the writing, producing a Privacy Impact Assessment in house format for a new feature or activity:

```
/privacy-legal:pia-generation
```

The triage result and the assessment are both drafts for attorney review, not legal conclusions.